A campaign strategist needs headlines that rest on scattered historical research and looks for an example of AI helping with that kind of job. One comes from the Radiant Data Hub, a Pacific Community Ventures (PCV) program that augments the data and AI capabilities of other mission-driven investors. PCV Chief Data Officer Sachi Shenoy told Anthropic in June 2026 about recent work with an organization called Sheconomy. Its founder, Janine, wanted to model what today's world would look like if, back in 1925, women had earned just as much as men and been just as represented in the economy and politics. PCV used Claude to help tie historical economics research together into the data-backed headlines behind Sheconomy's national campaign.